An autonomous run works from instructions written in advance, so those instructions need to stand on their own, state the work plainly, and describe what a successful result is. In a Claude Code cloud scheduled task (a research preview feature previously named a routine), that text is the saved prompt. Claude executes it on every run, and no other part of the task's setup matters more.